The developer portal for Anthropic's directory (claude.ai/directory/manage) reads a plugin's private GitHub repository only when all three of these conditions hold:

1. The GitHub account you connected on claude.ai can push to the repository.
2. You agree to the source upload, in which the repository's source goes to Anthropic for automated scanning and is visible to Anthropic reviewers.
3. The Claude GitHub App is installed on the repository and connected to your Claude organization.